Marcus built a report of skill usage for his hospital network's IT group, and a colleague says some skills from late in the alphabet are missing. His script reads one response and stops.

The Get Skill Usage endpoint of the Claude API (`GET /v1/organizations/analytics/skills`) uses cursor-based pagination and sorts results by skill name, so one response may not hold every row. A successful 200 response is a JSON object with two top-level fields:

- `data`: an array of per-skill usage rows.
- `next_page`: an opaque cursor for the following page, or null once no results remain.

Marcus should collect the rows in `data` and check `next_page` on each response. A non-null value means more rows exist, and null means he has them all. The endpoint requires a Claude Enterprise plan and a key with the `read:analytics` scope.